**How to Go from Estimate to Booking with the Uber Plugin for Claude**

The Uber plugin for Claude, found in the Claude marketplace, returns price and time estimates for Uber rides. These steps follow a trip from the first request to the booking.

1. **State both ends of the trip precisely.** The plugin's marketplace listing says that users ensure accurate pricing by providing a precise pickup and dropoff location. Give the exact place where the ride should start and the exact place where it should end.

2. **Name a product if you already have one in mind.** The plugin accepts requests for estimates on a specific Uber product type. The listing's own example of such a request is "Book an Uber Black".

3. **Read the options that come back.** The plugin displays the available ride options, such as UberX, UberXL, Comfort and Black. Pricing, estimated arrival times and product details are shown along with them, so you can weigh cost against timing before choosing.

4. **Move to the Uber app to book.** From the plugin you can jump directly into booking your trip in the Uber app. Every ride request is handed off to the official Uber app to be completed securely, according to the listing.

The handoff in step 4 applies to all ride requests, including one worded as a booking. A user who asks "Book an Uber Black" is naming a product type for the estimate, and the ride request itself is still finished in the official Uber app.